Telling Zoom's Video SDK apart from its Meeting SDK comes before any other preflight work on a Windows integration. The app should be a Video SDK custom session flow, and session events, not meeting semantics, should drive its UI and state. Where a wrapper platform is involved, synchronization across the JS/native bridge must be checked as well. The partner-built Zoom plugin in anthropics/knowledge-work-plugins gathers these points as step 1 of its Video SDK Windows runbook, titled "Confirm Integration Surface."